Moving from local Docker to Modal or to Kubernetes changes only the operational machinery surrounding the container; the agent, its image and its HTTP interface stay identical. One shared interface contract describes that HTTP interface, all three tiers conform to it, and it is what the Kubernetes gateway routes against. This is the design of the hosting example for the Claude Agent SDK research agent in the `claude_agent_sdk/hosting/` directory of Anthropic's claude-cookbooks repository.